**How do I get my notebook into `registry.yaml` in claude-cookbooks?**

There are two ways to add a cookbook's entry to `registry.yaml` in the anthropics/claude-cookbooks repository. One is to run this command, with the path of your notebook in place of the placeholder:

```
/add-registry <notebook-path>
```

The other is to add the entry to `registry.yaml` manually. Both routes satisfy the same item on the Cookbook Checklist in the repository's pull request template, a checklist meant for new cookbooks or significant updates to existing ones. That item reads: "Added entry to `registry.yaml` (run `/add-registry <notebook-path>` or add manually)".